**Choosing among the six kinds of grader for a Claude Code plugin eval**

A plugin author scoring a Claude Code eval case has six pass/fail checks to pick from. Matching a text pattern is `regex`. Counting calls to a tool is `tool_used`, and checking that one tool ran before another is `tool_order`. Confirming that Claude created a file is `file_exists`. Having a judge model apply a rubric is `llm`, while comparing the run against a reference transcript is `baseline`. These six names are the complete set of values that `claude plugin eval`, available from Claude Code v2.1.269, accepts in a grader's `type`.

```markdown
---
type: file_exists
path: "*.md"
---
```